`request-id` is the response header to quote when a Compliance API error is escalated to support. It arrives with the rest of an error response, which follows the standard Claude API error format: a non-2xx HTTP status code and a JSON body whose `error` object holds two fields, `type` and `message`. Because the value travels in a header and not in that `error` object, a client that logs only the JSON body loses it. Record the header together with the status code and body.